`session.status_idled` is the webhook event that Anthropic sends when a Claude Managed Agents session goes idle. Its payload is deliberately thin: `{type, id}`. A handler fetches the rest with two follow-up calls:

```
sessions.retrieve(id)      // metadata
sessions.events.list(id)   // output
```

The skill.md file of the Slack quickstart in Anthropic's claude-quickstarts repository describes this webhook as "a doorbell, not a delivery": push the signal, pull the data.